`agent.thinking` is the session event through which a Claude Managed Agents session reports thinking, the reasoning Claude does before it answers. The event contains no text. Thinking is always on in Managed Agents, and the agent definition has no `thinking` field. To tune it, set effort on the agent's model, which changes how readily and how deeply Claude thinks.